Transcript retention in Claude Code is measured in days and controlled by two different keys. The number of days transcripts are kept before deletion comes from `cleanupPeriodDays`, which all four settings files accept. Transcripts from the Code tab in Claude Desktop have their own age limit, set with `desktopSessionCleanupPeriodDays`. That one cannot go in a project's `.claude/settings.json` or `.claude/settings.local.json`; it belongs in user or managed settings.